**Starting fresh once, and invisible instructions afterward**

A member who declined to bring personal account data into an organization, and began without it, has both saved instruction values withheld by the Claude Compliance API's user preferences endpoint, a beta feature for Claude Enterprise organizations. So does a member who never answered before the deadline. It makes no difference if the organization that asked sits outside your parent organization. The request those members faced, to move their data or start fresh, is called a domain claim.